Leila, a business systems analyst, is documenting how her company's purchasing setup is organized: its departments, sites, accounting codes, form fields and access groups. She wants to know which of these Claude could look up for her in Zip, the procurement platform her company uses.

The Zip plugin's listing in the Claude Marketplace shows tools for company settings and configuration. For organization and accounting, it names `get_department`, `get_location`, `get_gl_account`, `get_item_account` and `get_currency`. Categories appear as `get_category` and `get_expense_category`. Fields and lookups appear as `get_field`, `get_options_for_field`, `get_lookup` and `get_lookup_option`. The list also includes `get_permission_group` and `get_context_library`. After connecting Claude to her Zip account, Leila can ask about these settings in plain language, under her own Zip permissions.